# How to Build Page 1 of an Initiation Report

These steps follow the quality checklist in the initiating-coverage skill, part of the equity-research plugin in Anthropic's anthropics/financial-services repository. The skill produces a DOCX report that begins research coverage of a company, and the checklist has a dedicated list for its first page.

1. **Set the header.** It reads "INITIATING COVERAGE". The checklist rules out "Company Update".
2. **Write a title around the thesis.** An event-driven title does not pass, and "Strong Q4 Results" is the checklist's example of one to avoid.
3. **Add the rating box.** It shows six items: rating, price, target price, 52-week range, market cap and EV (enterprise value).
4. **Draft 3-4 bullets.** Each is the length of a paragraph, uses the ■ character and has a bold header.
5. **Insert the financial and valuation metrics table.** It covers 2-3 historical years and 2 projected years.
6. **Mark the years.** Actuals take an "A" suffix and estimates take an "E" suffix. The same notation applies to years in the rest of the report.
7. **Put a source line on every visual.**

Page 1 is also subject to the formatting rules that cover the whole document. Layout is dense, at 60-80% page coverage with minimal white space, and every page combines text with a chart or table. Fonts stay consistent (Calibri, Arial or similar), headers and footers carry page numbers, and the report is built on a professional business report template.